`error.details.error_code` is the field to read when the Claude Platform Admin API refuses an `ant` CLI request during setup of customer-owned storage on Google Cloud Storage. Customer-owned storage is the Enterprise Frontier Safeguards (EFS, beta) feature that keeps a workspace's Sealed Safety Data in your own bucket. On a refusal, the CLI prints the whole response body, and the field is found in that output.